**The session Events API in Claude Managed Agents (beta)**

The session Events API, part of the beta Claude Managed Agents API, consists of three endpoints, each addressed to one session through the `session_id` path parameter. List Events and Send Events share a path and differ only in HTTP method: `GET` lists and `POST` sends. Stream Events uses `GET` on a path that adds the `/stream` suffix.

```
GET  /v1/sessions/{session_id}/events          List Events
POST /v1/sessions/{session_id}/events          Send Events
GET  /v1/sessions/{session_id}/events/stream   Stream Events
```